# Three Wrong Beliefs About Testing a Preserved-Thinking Fix

These corrections apply to Claude API integrations on models with preserved thinking: Claude Fable 5.2, Claude Mythos 5.2, Claude Fable 5.1, Claude Mythos 5.1, Opus 5.5+, Sonnet 5.5+ and Claude Haiku 5.5. On those models a `thinking` block's `signature` records the conversation that produced it. If your harness (the code that assembles requests) later rewrites an earlier turn, the request either fails (`error`) or loses the reasoning after the edit (`drop_block`). A fix is validated against the project's eval in three arms: Arm 1 is today's harness, Arm 2 is today's harness under `drop_block`, and Arm 3 is the repaired harness under `drop_block`.

**"Three arms means three eval runs."** Only Arms 2 and 3 are executed. Arm 1 is the score your eval already produced for the current harness. That number has one condition: if any of those past runs received a 400 from the preserved-thinking check, it is not a clean baseline.

**"The repaired harness should be compared with the `drop_block` run before it."** Arm 2 may have been answering with reasoning missing, so drawing level with it is not the goal. Arm 3 is held to Arm 1: its score has to fall within noise of the original harness's existing score.

**"Every remaining entry means the fix failed."** The API runs a separate model check, which decides whether the current model can read a block at all and which matters when a conversation switches models midway. Entries from that check go in their own tally. The zero that Arm 3 aims for concerns `prefix_binding_mismatch` entries, the ones raised when the replayed conversation no longer matches what the block recorded.